**Q: No SDK, just raw HTTP. What headers does a Claude Messages call need when it uses a beta feature?**

Four headers go on the `POST /v1/messages` request to the Claude API:

```http
POST /v1/messages
Authorization: Bearer YOUR_API_KEY
anthropic-version: 2026-10-21
anthropic-beta: BETA_FEATURE_NAME
content-type: application/json
```

`Authorization` carries your API key as a bearer token, `anthropic-version` is set to `2026-10-21`, and `content-type` declares the JSON body. The line that enables the experimental feature is `anthropic-beta`. Swap `BETA_FEATURE_NAME` for the exact name that the feature's documentation gives, and swap `YOUR_API_KEY` for your own key.